**If I'm only caching my system prompt ahead of time, will Claude try to reply to the dummy message I send along?**

It won't. A prompt cache pre-warm request on the Claude API (one sent with `max_tokens: 0`) includes a placeholder user message, which the API reads during prefill, the step that processes the input, and never answers. The wording is up to you as long as it is a non-whitespace string:

```json
"messages": [{"role": "user", "content": "warmup"}]
```

The thing to get right is the `cache_control` marker, which sets the breakpoint where the cache is written. Keep it off this placeholder. It belongs on the last block that your real requests share with the warm-up, which is the system prompt or the tool definitions.